Omar builds software for a greenhouse operator. He wants an agent to receive a live camera feed through MCP, and also to be told when a vent jams or a delivery arrives.

The Model Context Protocol Events extension covers only the second wish. SEP-3415 (created 2026-10-05, Final) leaves multimedia and high-throughput streams out of scope, because streaming media has fundamentally different transport, framing and backpressure requirements. Events is designed for rates at human and automation scale, which keeps the SDK surface tractable. A media primitive would be a separate proposal.

Omar models the discrete happenings as event types, each with a name, an `inputSchema` for subscription arguments and a `payloadSchema`, listed through `events/list`. The agent receives occurrences of the form `{eventId, name, timestamp, data, cursor}`. The video feed does not go through Events.